The runtime environment of an Agent Skill is set by the product surface on which the Skill runs. Agent Skills are packages of instructions, metadata and optional resources such as scripts that Claude uses when they are relevant to a request. Three surfaces have their own rules: claude.ai, the Claude API and Claude Code. They differ in how much network access a Skill gets and in how package installation is handled. An author should check those constraints for the intended surface and plan the Skill to work within them.